**Q: Our OpenTelemetry collector is reachable by IP address on port 8443. I assume I can put that straight into the endpoint URL of a telemetry destination in the Anthropic Terraform provider?**

A: No, that address breaks two rules. The `endpoint_url` argument of `anthropic_telemetry_destination` is the base URL of the collector's OTLP/HTTP endpoint, and it must use `https` with a hostname, not an IP address. A port is optional, but if you give one, it must be 443.

The URL also can't contain a query string, a fragment, or a username and password, and its length is limited to 2,048 characters. A value such as `https://gateway.example.com` fits these rules.